Both `mail.from` and `mail.recipients` take email addresses with no display name on a self-hosted Claude Managed Agents server. A display name is the readable label that some mail programs put in front of an address. The rule covers the sender and every single entry in the recipient list, so each value is the address alone:

```yaml
mail:
  host: smtp.example.com
  from: cma-server@example.com
  recipients:
    - alerts@example.com
```